A freelancer's cost sheet for a camera shop's product advisor has two price columns, input and output. The advisor runs on Claude Sonnet 4.6 and will soon reuse a long lens catalog across requests, so she needs to know whether two columns are still enough.

Prompt caching on the Claude API adds three prices per million tokens (MTok). Writing to the 5-minute cache costs 1.25 times base input, and writing to the 1-hour cache costs 2 times base input. Cache hits and refreshes have a multiplier that differs by model.

| Claude Sonnet 4.6 | Price per MTok |
| --- | --- |
| Base input | $3 |
| 5-minute cache write | $3.75 |
| 1-hour cache write | $6 |
| Cache hit or refresh | $0.30 |
| Output | $15 |

The hit price is 0.1 times base input on Sonnet 4.6. That ratio can't be copied to every model, so the sheet needs a per-model value.